In a dental-supply company's C# order portal, Claude will turn terse shipping codes into friendly status notes through Amazon Bedrock. The developer wants the program to stop with a clear message when AWS credentials are missing. The Anthropic C# SDK's Bedrock client is built in a way that allows this:

```csharp
using Anthropic.Bedrock;
using Anthropic.Models.Messages;

AnthropicBedrockClient client = new(
    await AnthropicBedrockCredentialsHelper.FromEnv()
    ?? throw new InvalidOperationException("AWS credentials not configured.")
);

var response = await client.Messages.Create(new MessageCreateParams
{
    Model = "global.anthropic.claude-opus-4-6-v1",
    MaxTokens = 256,
    Messages = [new() { Role = Role.User, Content = "Reword: backordered, ships Friday" }],
});
```

`FromEnv()` is awaited, and the `?? throw` clause covers a null result. The call goes to the `bedrock-runtime` endpoint. Claude Opus 4.6, like other models numbered 4.6 or lower, doesn't support API version `2026-10-21` on Bedrock. The latest SDK sends that version by default, so pin the last major version released before it.